**Q: I heard that you always change `parentSettingsBehavior` to `"merge"` when you deploy `disableRemotePreviewScripts` for Claude Desktop. Our laptops are already managed. Should I change it?**

Leave it alone. The `"merge"` advice is for a computer that receives no Claude Code managed settings yet. When the computer running Claude Desktop already receives them, add `disableRemotePreviewScripts`, set to `true`, to those existing settings and keep `parentSettingsBehavior` as it is there. That key keeps HTML previews in the Code tab's SSH and WSL sessions from running scripts, in the Browser pane from v5.1231.0 and in the file pane from v7.37095.0.

If a computer has more than one MDM policy or managed settings file, use the highest-ranked one.